How soon can a tester retry? A car-sharing startup changed the OAuth metadata for its fleet-booking tool two minutes after the last sign-in, and the next attempt still behaved the old way. The tool is an MCP server that Claude reaches through an MCP tunnel connector in Claude Enterprise.

The timing follows from how Claude stores metadata. When the connector uses a Tunnel OAuth configuration or split metadata, two methods by which Claude finds the sign-in endpoints, Claude saves the MCP server's metadata and the authorization server's metadata together. If both reads succeed, a sign-in makes Claude read both documents again once the saved copy is more than 5 minutes old.

The tester should let the copy age past 5 minutes and then sign in. If either read fails, Claude can instead keep the saved copy for up to 24 hours.